Keeping a Claude Code conversation in the terminal's own native scrollback is possible for users who do not want the fullscreen alternate-screen renderer. Anthropic shipped an opt-out for that renderer in release 2.1.132 of its terminal coding tool. It takes the form of an environment variable, and the setting to use is `CLAUDE_CODE_DISABLE_ALTERNATE_SCREEN=1`.